A golf club's IT contractor tightened the outbound firewall rules over the weekend. On Monday the tee-time agent can no longer reach the club's internal scheduling tools, although the credentials and configuration are unchanged.

The agent reaches those tools through MCP tunnels on Claude Platform (research preview). In that stack, cloudflared makes an outbound connection to the tunnel edge on port 7844, and a firewall blocking outbound TCP/UDP on that port is a common reason a tunnel won't connect.

The developer checks the cloudflared logs first, then asks the contractor to permit outbound traffic on port 7844 to the tunnel edge for both TCP and UDP. The egress range for this cloudflared-to-edge hop is listed in the tunnel's network requirements. If the port proves to be open already, the next suspect is a `TUNNEL_TOKEN` that is missing, expired or copied incorrectly.